Skill-creator helps authors tune the descriptions of their Agent Skills so that the skills trigger more reliably. It analyzes the current description against sample prompts and suggests edits that cut both false positives and false negatives. Anthropic notes that description precision becomes critical as an author's skill count grows: a description that is too broad causes false triggers, and one that is too narrow means the skill never fires.